An animation house runs its render-queue agent's sandbox on its own machines, using a self-hosted Claude Managed Agents environment. The agent must query an asset-library API that needs a key. The developer considers standing up a small web service that adds the key to forwarded requests.

Vault `environment_variable` credentials are not yet supported on self-hosted sandboxes. When vault credentials don't fit, the answer is to register a custom tool, one that the developer's own application executes:

1. The agent emits an `agent.custom_tool_use` event.
2. The orchestrator, the application driving the session, reads the event's `evaluated_permission`.
3. If the call is allowed, the orchestrator makes it with the key it already holds.
4. It returns `user.custom_tool_result` over the same authenticated event stream.

No public endpoint is exposed, so the forwarding service isn't needed, and the sandbox never sees the secret.